At a property management firm, a simple intake agent with little access passes requests to a second agent that can issue payments. The operations director asks what happens if someone takes over the simple one, since it can do so little itself. Anthropic's guide "Zero Trust for AI Agents" describes the danger as the confused deputy problem. A compromised low-privilege agent relays valid-looking instructions to a high-privilege agent, which executes them without verifying the original user's intent. In the firm's setup, the payment agent could act on a request that no real user intended. The guide notes that in multi-agent systems trust relationships are dynamic and often implicit, and that the problem is amplified when agents routinely coordinate and delegate.